Aisha, a marketing analyst, added a plugin catalog in Claude Desktop on third-party (3P) without going into **Code**. She keeps a calendar reminder to check it for newer versions. A colleague who added the same catalog last week says his plugins stay current with no effort.

He has the **Sync automatically** switch on. In Claude Desktop 20.12914.0 or later, each marketplace that a user adds outside **Code** has this switch. It is on by default in the window that adds a marketplace, and it is off for marketplaces that were added before the update, which is Aisha's case.

Once she turns it on, Claude Desktop updates that marketplace's plugins after each launch and then about once a day. It doesn't ask first, and an update can bring new hooks and programs, so she should weigh that before dropping her reminder.